**`user_ids[]` narrows, `include_unset` widens**

`user_ids[]` restricts the Claude Compliance API user preferences list (beta, Claude Enterprise organizations only) to chosen members and takes up to 10 user IDs. `include_unset=true` works in the other direction. By default the list has only members with at least one instruction value set and not withheld, where withheld means the endpoint hides both values. The flag expands it to every current member, using `null` for unset or withheld values. `user_ids[]` applies to either list. Every page must repeat the same values for both parameters, or the call returns 400 Bad Request.